"Causes measured and decided" is the section of a Claude API preserved-thinking migration report for history edits that have no append-only form, meaning they cannot naturally be expressed by only adding to the conversation. On a model such as Claude Fable 5.1, these edits keep invalidating later `thinking` blocks. Each entry states what was measured, the cost of keeping the edit, and the setting chosen: `"error"`, which fails the request, or `"drop_block"`, which loses the reasoning after the edit and keeps serving. Production must never use `"error"` while a measured but unfixed cause remains.